**Use absolute paths for MCP header scripts in worktree sessions**

If your Claude Code sessions enter worktrees, give an MCP server's header script as an absolute path whenever the server was supplied through `--mcp-config`, through the SDK (`mcpServers` option or `setMcpServers()` method), or by an agent file inside your project. For those sources the script starts in the session's primary working directory, and that guarantee ends once Claude moves into a worktree partway through the session. The setting that holds the script is `headersHelper`, the shell command that emits headers at connection time.